eSentire's Atlas platform, which runs autonomous threat investigations with Claude, executed more than 5 million tool calls over 12 months, according to Anthropic's customer case study on eSentire. The case study translates that volume into human terms: it represents 468,000 hours of equivalent expert effort, with each tool call averaging roughly 5 minutes of analyst work. eSentire is a managed detection and response (MDR) provider.